**Q: Presumably the Clinical Trial Forecast skill puts every drug against the same target into one class, antibodies and small molecules alike?**

A: It separates them. In the Clinical Trial Forecast skill from Anthropic's anthropics/life-sciences repository, `registry.mechanism_classes` in the `project.json` configuration lists 10-30 classes at the granularity the literature compares drugs, so an antibody and a small molecule against one target are separate classes. The list covers the drug's own class and its competitors. Claude leaves out "other", "non-drug" and "unknown" because the tools add them. A different list, `registry.analog_features`, holds 3-6 features that make another program a precedent for this one regardless of indication.